**Q: I've always assumed that if a distributor loses its GPL v3.0 rights, everyone who got copies from that distributor loses theirs too. Is that how it works?**

No. Section 8 of the GNU General Public License v3.0, the license text printed for FFmpeg 7.0.2 in the THIRD_PARTY_NOTICES.md file of anthropics/skills, says that termination of one party's rights "does not terminate the licenses of parties who have received copies or rights from you under this License." Those recipients keep their licenses. The terminated party is in a different position. If its rights have been terminated and not permanently reinstated, it does not qualify to receive new licenses for the same material under section 10, which otherwise licenses recipients automatically.